**How do I tag Claude Agent SDK or Claude Code traffic with a customer's user profile? Ideally one long-running process handles all our customers.**

Add `anthropic-user-profile-id` as a custom header on the requests that the Claude Agent SDK or Claude Code makes, with the customer's `uprof_` ID as its value. That ID names the user profile that attributes traffic to one end customer.

The single-process design won't work, because a custom header applies to the whole process. Run a separate process for each end customer. Authenticate with a credential from the organization that created the user profile, not with a claude.ai login. If you run on Amazon Bedrock, contact your Anthropic account team instead of using the custom header.